**Checking whether two plugin security scans covered the same files**

To tell whether two security scans of a Claude plugin looked at identical content, compare their fingerprints of the scanned files: matching values mean matching content. No comparison is possible when the fingerprint is null, which is the case for a scan that had not finished and for one recorded before fingerprints were stored. In the Compliance API activity feed (`GET /v1/compliance/activities`), this fingerprint appears as `content_hash` within the optional `scan` object of `claude_plugin_security_scan_override_updated`, the activity for allowing a plugin version despite its scan verdict or revoking that allowance.